**Questions and answers: speakers, languages and replays at Code w/ Claude 2026 Tokyo**

*Who was the speaker for the Community general session?*
Boris Cherny of Anthropic was the listed speaker. The agenda placed the session on the Founder stage from 09:30 to 09:45 Japan Standard Time (JST), directly after check-in and breakfast.

*Which talk covered Bun?*
"Rewriting Bun in Rust" was scheduled for the Founder stage, from 15:30 to 16:00 JST. Jarred Sumner of Anthropic was named as its presenter.

*Were sessions in English or Japanese?*
Both languages were used. Sessions ran primarily in English, and the ones in Japanese were marked on the agenda as "presented in Japanese". Neither Cherny's session nor Sumner's carried that mark. "The last mile is the spec", a Founder stage session by Hitoshi Tsuyuki and Sumiki Hori of Tsukumo Labs Inc., did carry it.

*Was interpretation offered?*
Yes. Live simultaneous interpretation was available in both directions for the whole event. Office hours were conducted in English.

*Can someone who missed the event still watch material from it?*
Keynotes, demos and conversations with the teams behind Claude were recorded at Code w/ Claude 2026 Tokyo, and those recordings are ready to replay.